**Upload custom apps: deploying the Claude for Microsoft 365 add-in**

Upload custom apps, found in the Microsoft 365 Admin Center under Settings, Integrated apps, is where an admin deploys the Claude for Microsoft 365 add-in for third-party platforms such as Amazon Bedrock or an LLM gateway. After the setup wizard generates the manifest files:

1. Select "Office Add-in" as the app type and upload `manifest.xml`. For Outlook, repeat with `manifest-outlook.xml` as a second custom app.
2. Choose who gets the add-in.
3. Accept permissions and finish deployment.